**Marketplace credential and plugins from other repositories**

The marketplace credential is the credential configured for an organization's plugin marketplace in Claude Desktop on 3P. When a git-hosted marketplace lists a plugin from another repository, the app uses this credential to clone that repository only if it sits on the same git host as the marketplace. A host shared by many organizations, such as `github.com`, adds a second condition: the two repositories must have the same owner.